# Decision guide: managing chat history on the Claude API

**Does my app have to send earlier messages again?**
Yes, in the standard pattern. The Claude API has no memory of earlier messages, so an app that chats with Claude sends the whole conversation along with each new message.

**What if I don't want to send the whole conversation every time?**
Try message threads. This feature is the option for apps that prefer not to resend everything with each message. It is a beta feature.

**A user gave wrong information earlier. Should I edit that message or add a new one?**
Add a new one. Suppose a shopper asking about a return realizes that the order number in the first message was wrong. The app keeps that first message as it is, and the right number goes in the shopper's next message.

**Should I tidy up Claude's earlier replies before resending them?**
No. Every message in the list should stay the same during the conversation, and that includes Claude's replies.

**Which other parts of the request should stay fixed?**
Two more: the system prompt, and any tools, meaning functions that Claude can use.

| Situation | Choice |
|---|---|
| A new message arrives | Send the whole conversation with it |
| You don't want to resend everything | Try message threads (beta) |
| An earlier message is wrong | Keep it and correct it in the next message |
| Messages, system prompt, tools already sent | Keep them the same |